Thinking blocks stop being valid once a previous turn in the conversation has been edited. Picture a chat product built on Claude Fable 5.2 (model ID `claude-fable-5-2`) that lets users revise a message they sent several turns ago: that revision is an edit to an earlier turn, so it triggers the invalidation. Claude Platform covers this behavior under the name preserved thinking.